A data analyst reading conversation logs notices that one specialist never appears alone: whenever it runs, another has just run before it. She wonders whether the two should be one.

The support-desk example in anthropics/single-agent-loop-kit plants exactly this pattern. In the made-up Tamberwick Home system, the `shipping` subagent cannot work without the tracking id that the `orders` subagent returns, as `app/prompts/shipping.md` shows. In the 200 synthetic production traces, shipping runs right after orders every time it runs, which happens in 96 of 200 traces, a coupling of 100%. Both prompts are also only a few lines long with almost no procedure.

On that evidence the example's answer key gives `orders` and `shipping` the verdict `merge`, then fold: combine the two first, then bring the combined work into the single loop.